**Can Claude use discussion that happened before it joined?**

A team may have been talking in a channel long before adding Claude, and those earlier messages are still available to it. Other people's private channels and direct messages (DMs) are a different matter, because Claude has no way to read them from where it is. This is how access works for Claude Tag in a public channel: the channel's whole history plus whichever tools are connected to that channel.